Fatima, a data analyst on Linux, granted Claude permission to write to her output folder months ago. After an update, writes to that folder stop working. Looking closely at her settings, she spots an accidental blank character at the end of the folder's path.

That trailing space is the likely cause. Claude Code's sandbox uses `allowRead` and `allowWrite` to list the paths that sandboxed commands may read and write. Version 2.1.349 changed how it treats sandbox paths that end in a space on macOS, Linux and WSL: `allowRead` and `allowWrite` open only that exact name. Her entry therefore opens a name that ends in a space, which is different from the name of her real folder. The advice for this change is to remove stray spaces from these paths, so Fatima deletes the space and checks her other entries for the same slip.